Kwame leads a small team of C++ programmers who have been asked to put a Zoom video session inside a Linux desktop program. He has two interface toolkits in mind and wants to know whether his team can keep writing C++ with either one.

Both options stay in C++, according to the Qt vs GTK comparison in the Zoom plugin's SDK wrappers guide (part of Anthropic's knowledge-work-plugins repository). The difference is how C++ reaches the toolkit. Qt is used from native C++. GTK is used from C++ through GTKmm, a wrapper, so the guide's GTK sample is written with classes such as `Gtk::Window` and `Gtk::Box`:

```cpp
class MainWindow : public Gtk::Window {
```

The native Zoom SDKs are themselves written in C++, and the guide's GTKmm app makes direct C++ calls into `libvideosdk.so`. If Kwame picks GTK on Ubuntu or Debian, the guide has him install `libgtkmm-3.0-dev`.